**Separate app registration or custom domain: staying on Entra v1.0 tokens**

A separate app registration and a custom domain are two ways to leave a Microsoft Entra API registration on v1.0 access tokens while connecting an MCP server to Claude. The separate registration is possible only if the MCP server accepts v2.0 tokens: create a registration for that server alone, expose a scope on it, register the server URL there, and have clients request that scope. With a custom domain, serve the MCP server from a domain verified in the tenant and register that URL.